**Capping the lifetime of federated JWT assertions in the Claude API**

Forty-nine hours, or 176400 seconds, is the highest lifetime cap that an organization can place on JWT assertions from a trusted external OIDC identity provider; the lowest is 1 second. Lifetime here means the gap from the `iat` claim to the `exp` claim. Both claims have to be present in the assertion, and leaving out `iat` leads to rejection. The cap is stored per federation issuer as `max_jwt_lifetime_seconds` and can be changed with the beta Update Federation Issuer endpoint, `POST /v1/organizations/federation_issuers/{federation_issuer_id}`.